A new dynamic workflow run (beta) can show up in a session after you ended the previous one on your self-hosted Claude Managed Agents server. The `end-run` command stops existing runs, while the session's agent remains free to launch another. Preventing that takes two actions in order: save the files you want to keep, then archive the session.